Inappropriate language, or other behavior deemed unprofessional or unwelcome in the community, brings a written warning delivered in private. Community leaders use it to make clear what the violation was and why the behavior was inappropriate, and a public apology may also be requested. This response is named Correction, the first of four enforcement levels in the Code of Conduct of the GitHub repository anthropics/claude-code-playground.